Taxes are charged as Taxable Income × Tax Rate, and Taxable Income is pre-tax income (EBT) after deducting NOL Utilization, the use of net operating losses drawn from the NOL schedule. EBT is reached by subtracting Interest Expense below the EBIT and EBITDA lines, and the Taxes deduction is the last step before Net Income. This ordering comes from the income statement structure in the formula reference of the 3-statement-model skill, part of the model-builder plugin in Anthropic's anthropics/financial-services repository.